**Pseudocode for picking up where the last poll stopped**

*Short version please: what does a production poller for the Claude Compliance API Activity Feed look like?*

Use a catch-up loop, which fetches the activities recorded since your last poll and is driven by `has_more` and `first_id`:

```text
cursor = stored_cursor
loop:
  page = GET /v1/compliance/activities?before_id={cursor}&limit=5000
  store(page.data)
  if page.first_id is not null:
    cursor = page.first_id
  if not page.has_more: break
persist(cursor)
```

Each pass stores the page's data, moves the in-memory cursor to `first_id` when one is present, and exits once `has_more` is `false`. Note the position of `persist(cursor)`: it runs a single time, outside the loop. The `limit` of 5,000 is the maximum page size.